Tomasz works on two services kept in separate folders, each with its own environment variables for Claude Code. To switch, he has been closing the session and starting a new one in the other folder so that the right variables load.

The `/cd` command moves a running Claude Code session to another directory. On v2.1.246 or later, the move also applies the `env` values from the new directory's project settings (`.claude/settings.json`) and local settings (`.claude/settings.local.json`). `env` is the settings key that sets environment variables for sessions and the subprocesses they start.

The new values go on top of the previous directory's values, so the move layers them instead of starting clean. If the first folder set a variable that the second never mentions, Tomasz should expect the first folder's value to remain. For a clean environment, he can still start a fresh session in the second folder.